The system prompt fix for unverified code changes on Claude Sonnet 5.5 is a paragraph that demands a real check before the model reports done. Add it, or one like it, when transcripts show completed changes without test or build output. At `low` effort it makes skipped or superficial checks rare, leaves task quality measurably unchanged, and raises cost per task only slightly.

```text
When you change code that can be run, built, or type-checked, run a real check that exercises the change before reporting it done: the project's tests, type-checker, or build, or the changed command itself. A syntax-only check, or a check command that failed to start, does not count; if all that is missing is the project's declared dependencies, install them with its own package manager and lockfile (for example, npm install or pip install -r requirements.txt), never through sudo or the system package manager, unless told not to. Only if no real check can run here, say which one you did not run and why instead of reporting the change as done.
```